Claude Sonnet 4 (`claude-sonnet-4-20250514`) and Claude Opus 4 (`claude-opus-4-20250514`) share one lifecycle on the Claude API. Anthropic deprecated both on April 14, 2026 and retired both on June 15, 2026, so requests to either now fail. Their replacements differ: Anthropic recommends `claude-sonnet-5-5` in place of Claude Sonnet 4 and `claude-opus-4-8` in place of Claude Opus 4.